**What to keep out of `/memories`**

A password, a token or an API key has no place in storage that Claude reads and writes across conversations, and the same goes for any other secret. User data is not flatly banned, but regulations on data privacy (GDPR, CCPA) should be checked before it is saved, and personally identifiable information deserves care. These rules govern the `/memories` directory of the memory tool, a client-side tool of the Claude API.